# Troubleshooting: Claude Code ignores interface keys in `settings.json`

**Symptom.** You added the following to `~/.claude/settings.json`, yet the left arrow still opens agent view, the pull request badge is still in the prompt footer, and `Ctrl+G` opens your external editor without Claude's last response.

```json
{
  "externalEditorContext": true,
  "leftArrowOpensAgents": false,
  "prStatusFooterEnabled": false
}
```

**Cause.** All three are global config keys, which Claude Code keeps in `~/.claude.json` and ignores in a `settings.json` file. The same applies to `showNotificationPreviews` (v2.1.348 or later). The two paths look alike: `~/.claude/settings.json` is the user settings file, while `~/.claude.json` is the global config.

**Fix.** Move the keys into `~/.claude.json`. You can also use `/config`, where `externalEditorContext` is listed as **Show last response in external editor**.

**If something still seems active after the move**, check whether you attached to the session from agent view. Two behaviors remain there by design:

- *The left arrow still does something.* With `leftArrowOpensAgents` set to `false`, the shortcut that backgrounds a session and opens agent view is off. In a session attached to from agent view, however, `←` on an empty prompt continues to detach.
- *A pull request link still appears.* With `prStatusFooterEnabled` set to `false`, Claude Code skips the footer's pull request and merge request check and shows no status badge. An attached session can nonetheless show a plain link to a pull request linked to that session.

Neither case means that the key was ignored.